Seeing `"has_more": true, "next_page": "page_xyz..."` in a response to a `limit=7` query means further results are waiting. Copy the `next_page` token into a `page` parameter and send the same query again:

```bash
curl "https://api.anthropic.com/v1/organizations/usage_report/messages?\
starting_at=2025-01-01T00:00:00Z&\
ending_at=2025-01-31T00:00:00Z&\
limit=7&\
page=page_xyz..." \
  -H "anthropic-version: 2026-10-21" \
  -H "x-api-key: $ANTHROPIC_ADMIN_KEY"
```

The download is finished once `has_more` comes back `false`. This loop is how both `/v1/organizations/usage_report/messages` and `/v1/organizations/cost_report` paginate in Claude Platform's legacy Usage and Cost API for Claude Console organizations.